Expiration for files on the Claude API is expressed through `expires_in_seconds`. It sits alongside three other operations: uploading a file, downloading a file, and referencing a file inside a message. These all belong to the Claude Files API. Projects whose code still mentions `files-api-2025-04-14` can move forward using the migration steps that Anthropic has published for the Files API.